The kiosk in a community makerspace keeps the laser cutter's manual as a PDF on its local drive. A Python script should send it to Claude for answers with page references, but the developer is stuck on turning a binary file into something a request field can hold.

For citations on the Claude API, an inline PDF travels as a base64 string. Read the bytes, encode them, and decode the result into text:

```python
import base64
import pathlib

pdf_base64 = base64.standard_b64encode(
    pathlib.Path("/path/to/document.pdf").read_bytes()
).decode()

document = {
    "type": "document",
    "source": {
        "type": "base64",
        "media_type": "application/pdf",
        "data": pdf_base64,
    },
    "title": "Laser Cutter Manual",
    "citations": {"enabled": True},
}
```

The string is the `data` value of the `base64` source. Place this block in the user message's `content` when calling `client.messages.create` with a model such as `claude-opus-5-6`. A scanned manual without extractable text can't be cited.